An agent working inside a limited-network cloud environment may still have to contact a few specific hosts. Claude Managed Agents (beta) handles this in the environment's network setting, where the developer lists each host that the agent needs. In Rust, the list is passed to `.allowed_hosts([...])`, called on `BetaLimitedNetworkParams::new()` from `anthropic::types::beta::environments`. The `...` below is a placeholder for the actual hosts.

```rust
let network = BetaLimitedNetworkParams::new().allowed_hosts([...]);
```